**My logs show `unavailable` from the Claude API's tool search tool when a search took too long. Shouldn't a timeout have its own code? What's the full list?**

For tool search, `unavailable` is how a timeout is reported. The API does define `execution_time_exceeded`, but tool search never returns it. These are the `error_code` values you can see in a `tool_search_tool_result_error`:

- `invalid_tool_input`: the search input was invalid, for example a malformed regex or a pattern longer than the 200-character limit.
- `unavailable`: the search couldn't run, for example because it timed out or the service was unavailable.
- `too_many_requests`: the rate limit for tool search operations was exceeded.

All three arrive in the body of a 200 response, next to an `error_message`, rather than as HTTP errors.